Picking the tool-use blocks out of message content so that Sorbet, the Ruby type checker, knows their class takes one of three forms in the Anthropic Ruby SDK: a `case … when Klass` statement, an `is_a?` check, or `content.grep(Anthropic::Models::ToolUseBlock)`.

```ruby
block.is_a?(Anthropic::Models::ToolUseBlock)
```

The form to avoid is `case … in`. Sorbet gains no type information from it, and under the `typed: strong` sigil it refuses the construct as an untyped branch.